**When the effort level should be chosen up front**

Two conditions together call for a fixed effort level in the Claude Messages API. The first is that the application relies on prompt caching throughout a long session. The second is that the model offers no per-message effort, the `system`-message mechanism that changes the level while keeping the cache. Under both conditions, the only remaining way to vary effort is the request-wide value, and changing it can invalidate all or part of the cache. The remedy is to select a level when the session begins and send the same `output_config.effort` every time.